A podcast producer uses Claude to prepare episode notes and has only half an hour to verify them. She can't check every line, so she needs to know where invented details are most likely to hide.

Hallucinations, the errors in which an AI model such as Claude makes something up, are most likely in a few situations:

- when the request is for specific facts, statistics or citations
- when the topic is obscure, niche or very recent
- when the question concerns real but not widely known people or places
- when exact details like dates, names or numbers are needed

The producer can spend her time accordingly. A guest's biography, if that guest is not widely known, deserves a careful check, as do any quoted statistic, any cited study and anything about very recent events.